# How to Collect Zoom Contact Center Credentials, Location by Location

The contact-center skill of the Zoom plugin, a Claude plugin for building Zoom integrations, records where each Zoom Contact Center environment variable is found. Several variables share a location, so the steps below group them by place. Each step also gives the condition under which the skill lists a variable.

1. **Go to Zoom Marketplace -> OAuth app -> App Credentials.** Copy `ZOOM_CLIENT_ID`, which identifies the OAuth app to Contact Center APIs, and `ZOOM_CLIENT_SECRET`, which serves the OAuth token exchange. API/OAuth integrations require both.

2. **Open Contact Center Admin -> Flows -> Entry Points.** Three routing IDs come from here. `ZCC_CHAT_ENTRY_ID` routes the chat entry point in web/chat entry flows. `ZCC_VIDEO_ENTRY_ID` routes the video entry point in video engagement flows. `ZCC_ZVA_ENTRY_ID` handles Virtual Agent entry routing and is optional.

3. **Follow Contact Center Admin -> Campaign Management -> Web and In-App -> Embed Web Tag.** Two keys share this path but do different jobs. In campaign/web embed mode, `ZCC_CAMPAIGN_API_KEY` supplies campaign authorization for the web embed. In Web SDK/embed mode, `ZCC_WEB_API_KEY` is used for client-side Contact Center embed initialization.

4. **Check the Contact Center campaign/flow callback configuration.** This is where `ZCC_SCHEDULED_CALLBACK_API_KEY` is found. It applies to scheduled callback flows, where it authorizes callback scheduling.

Of these four locations, only the first is in Zoom Marketplace. The values in steps 2 through 4 come from Contact Center's own administration and configuration.